**Mandated bid structure (supplier-quote-request skill)**

The bid structure is the list of items that the bid-comparability reference of Claude for Manufacturing's supplier-quote-request skill tells a buyer to require in every bid:

- unit price at each stated quantity
- tooling and NRE (non-recurring engineering) priced separately
- tooling ownership
- lead time
- minimum order quantity, which frequently turns out to exceed the quantity quoted
- currency, stated explicitly
- price validity period
- exclusions or assumptions, listed rather than implied